Grok Build, the AI coding platform listed on Claude Marketplace, routes each request to a model chosen for that request. According to its listing, the choice is the best model for the task at hand, and the routing balances intelligence and cost. The listing presents this capability under the heading "The right tool for the job".